A list of expenses, a set of packages or a board of tasks is the kind of structured application data that the email-agent demo (anthropics/claude-agent-sdk-demos repository) is designed to keep persistently. Its UI State and Components Specification calls this data UI State. The React code that draws such data for the user inside the chat interface has a separate name there: Components.